**Creating, previewing and cancelling signature requests from Claude**

Creating a signature request, previewing it and cancelling a request each correspond to a named tool in a Claude marketplace plugin. Creation matches `signeasy_create_signature_request`, the preview matches `signeasy_create_signature_request_preview`, and cancellation matches `signeasy_cancel_request`. The marketplace listing that names them describes a plugin for checking contract status, recent activity and signer progress in natural language. They belong to the Signeasy plugin for Claude.